**Q: My proof splits into two cases. One fell out easily and the other won't budge. What would the math-olympiad skill have me do?**

Step back before grinding. Step 5b of the math-olympiad skill, from the plugin of that name in anthropics/claude-plugins-official, covers this situation. Before working through the hard case, it says to ask whether there is a route that makes the split disappear. The pattern it points to is that the hard case's own hypothesis often implies something strong about an intermediate object you haven't looked at. That implication can be used directly instead of the original chain of argument. The skill also counts this as a win for its presentation pass, because the split-free proof is both shorter and more general.